Counting tokens for a Claude Sonnet 5.6 request can fail for the same reason that sending it fails: the request tries to force a tool call. The 400 error reads `tool_choice: type "tool" and "any" are not supported for this model.` Code carried over from Claude Haiku 4.5, Haiku 5.5, Sonnet 4, Sonnet 4.5, Sonnet 4.6 or Sonnet 5 must let the model choose, explain in the prompt when to use the tool, and cope with a reply that skips it. The setting for that is `{"type": "auto"}` in `tool_choice` (Java, PHP: `toolChoice`; C#, Go: `ToolChoice`).